Claude 4.6, the models that came before it, and Claude Mythos Preview are the only models on the Claude API that accept extended thinking. A developer who wants that mode must first confirm that the target model belongs to this set. The mode is then requested by giving the `type` field of the `thinking` parameter the value `"enabled"`, written in short form as `thinking.type: "enabled"`.